`next_page` is a top-level field, typed string or null, in the response of the Claude API's Get Activity Summaries endpoint (`GET /v1/organizations/analytics/summaries`). It is defined as an opaque cursor for the next page, or null when no more results remain. Currently it is always null, because the endpoint returns the day series in full. The endpoint is available to Claude Enterprise organizations and requires an API key with the `read:analytics` scope.